# MaestrIA and ARIA: Two Diagnostic Systems Compared

Two prize winners at the Built with Opus 4.7 Claude Code hackathon put a veteran practitioner's judgment into software. MaestrIA, by Benjamin Torralbo, diagnoses home repairs. ARIA (Adaptive Runtime Intelligence), by Idriss Benguezzou and Adam Hnaien, monitors factory machines and took the Best Use of Claude Managed Agents prize.

**Trigger.** MaestrIA starts when a person photographs a problem, describes it by voice or text, and shares a location. ARIA watches continuously and acts when an agent detects a failure or predicts that one is imminent.

**Expert knowledge.** Every MaestrIA diagnosis receives a JSON file distilled from Torralbo's interviews with his carpenter father: 17 diagnostic rules, 7 native Chilote woods, 16 terms of local trade dialect, 19 benchmark prices and 9 common mistakes of the craft. The file moved his eval from 74% to 81% against a human master's judgment, with no system prompt changes. ARIA turns an experienced maintenance engineer's instincts into an affordable, fast-to-set-up system. It profiles a plant within 15 minutes from a manufacturer's PDF and four plain-language calibration questions.

**Agents.** In MaestrIA, Claude streams its reasoning with animated bounding boxes over the photos; the agent later maps nearby maestros (tradespeople) filtered by trade while a second agent drafts a WhatsApp message. In ARIA, five agents watch live signals.

| | MaestrIA | ARIA |
|---|---|---|
| Output | Structured diagnosis | Work order |
| Contents | What's broken, material, severity 1–5, budget, time estimate | Component, failure mode, urgency, parts, intervention window |